The platform team at a video streaming company wants to tighten where Claude answers in Slack. Their draft rollout says: shut Claude off everywhere on Monday morning, then re-enable the good channels over the week. The on-call channel, where engineers use Claude daily, has never stored a setting of its own.

That order would silence Claude for the on-call engineers. Turning Claude Tag (Claude in Slack) off by default also turns Claude off in channels that are in use. A channel inherits its settings from its workspace and the organization's Slack defaults, so one with no stored value follows them.

Reverse the plan. Use the Claude Tag API, in beta for Claude Enterprise organizations only, to set up every approved channel with `enabled` set to `true` first. Once that list is finished, start the steps that turn Claude off by default.